When everyone with an address on a company's verified email domains is signed out of Claude or Claude Console and has to return through an email login link, that matches the effect of fully disconnecting single sign-on (SSO). On Team plans, Enterprise plans and Console organizations, an administrator should expect this sign-out before removing the SSO connection, because the step can't be undone. The action behind it is "Delete connection" in the **Danger zone** of "Manage SSO."